**If you had to say it again, it probably belongs in the Skill**

"Always exclude test accounts" is the sort of rule a developer may end up typing more than once during a BigQuery analysis with Claude, next to field definitions, names of tables and frequently used query patterns. Supplying such context while prompting normally, with no Skill involved, shows what similar tasks will need. The Claude instance in that session is called Claude A, and the context collected there is the reusable pattern that a new Agent Skill should capture.